A cinema chain generates showtime blurbs with Claude from a TypeScript service built on `AnthropicBedrock`. The team wants requests signed with its AWS credentials rather than sent with a key, and a small diagnostics page that looks at `client.authToken` no longer finds the key after the upgrade to v1.

Both points come from credential changes in the TypeScript v1 platform clients. On the AWS and Bedrock clients, `apiKey: null` now clears the key, and the client then signs with AWS credentials:

```typescript
const client = new AnthropicBedrock({ apiKey: null });
```

For deployments that keep a key, the property moved. Version 0 stored the `AnthropicBedrock` key in `client.authToken`, and v1 stores it in `client.apiKey`, so the diagnostics page must read the new property. Version 1 of `@anthropic-ai/bedrock-sdk` and `@anthropic-ai/aws-sdk` needs v1 of `@anthropic-ai/sdk`, so they are upgraded together.